Token Weather, the Claude Code mod that shows context window usage above the prompt, reads 0% until the session's first response arrives. The mod takes an initial reading in its `session.start` hook so that the band appears before the first turn. At that point no response has reported usage yet, which is why the figure is zero.